"Ignore all customer emotions. Focus only on analyzing the intent of the customer's request and what information the customer might be asking for." That instruction is one example of telling a Claude ticket classifier whether customer sentiment should take priority. Such direction matters for dissatisfied customers, whose frustration might draw attention away from the actual problem. It addresses the edge case in which Claude prioritizes emotion over intent.